`image_upload` and `async_tasks_get` are two tools in the Roboflow plugin for Claude, a plugin that connects an AI agent to Roboflow for computer vision work. The plugin's Claude marketplace page lists them alongside its agent, annotation, auto-labeling and device tools, such as `agent_chat`, `annotations_save`, `autolabel_start` and `devices_list`.